Ahead of a contract's delivery month, a junior trader on a government bond desk needs to know which of the eligible bonds a seller would most economically hand over, and whether the futures price looks fair.

The tool for this on LSEG's LFA MCP Server is `bond_future_price`, which calculates bond future pricing and analytics. It returns five things: fair value, identification of the cheapest-to-deliver bond, the delivery basket (the bonds eligible for delivery), conversion factors, and contract DV01, the contract's sensitivity to a one-basis-point yield move. The cheapest-to-deliver result answers his first question, and fair value gives him a figure to set against the market price. In the LSEG Financial Analytics Plugin, `bond_future_price` belongs to the Bond Pricing category, placeholder `~~bond-pricing`, together with `bond_price`, which prices bonds themselves.